A developer of a help-desk ticket router has saved forty old tickets in a spreadsheet and calls it his test set. Nothing feeds them to the Claude-powered router, and nothing says whether a routing was right. He has one of the three parts that make up an eval for a Claude-powered app:

1. A set of input examples, which his tickets could supply.
2. A way to run the app against each input.
3. A way to grade each output.

He is missing the second and third. The part that runs the app, called the runner, is usually a plain Python script. The grading method decides how each routing result is scored. The `/claude-api build-eval` command in the `claude-api` skill interviews him and builds a runnable eval with all three parts, pausing for his approval on inputs and grading.